**The cost of ambiguity for MCP implementers**

A developer reading the 2025-11-25 transport rules of the Model Context Protocol (MCP) could not be sure whether a server was allowed to request sampling, elicitation or roots with no client request in progress, because the text said only **SHOULD**. The same vagueness stood in the way of future transport implementations. Those two problems are why the alternative of leaving the language alone, titled "Keep Current Ambiguity", was rejected in SEP-2260. That proposal dates from 2026-02-16 and is now Final; present-day requirements live in the current specification.